Full-screen captures from a furniture workshop's cutting-layout agent go through a resize function and work fine. Close-ups skip that step: when Claude Opus 5.5 asks to inspect a region, the handler returns a large crop straight from the native high-resolution capture, and the request is rejected.

The agent uses the computer use tool, `computer_toolset_20260801`, on the Claude API. Images returned for its `zoom` member follow the same rule as those for `screenshot`: they must already fit within the model's image size limits. The toolset takes no display dimensions, and the API does no downscaling, so an oversized image in a `tool_result` produces a validation error. The workshop's fix is to route both handlers through one size check that shrinks anything over the limit before the result is built.